When a language model writes a response, there is a certain quantity of text it can refer back to as it produces each new piece of output. That quantity is called the context window. Developers working with Claude or other language models can think of it as working memory, and should keep it distinct from training data, the much larger body of text the model learned from.